In Claude Managed Agents (beta), a dynamic workflow run inside a multiagent session emits seven kinds of event: `workflow_run.created`, `workflow_run.status_running`, `workflow_run.status_idle`, `workflow_run.status_ended`, `workflow_run.error`, `workflow_run.phase_started` and `workflow_run.phase_ended`. All seven include a `workflow_run_id` field. The events arrive on the primary thread's stream and are also returned when the session's events are listed. They have no webhooks.